**URL mode elicitation keeps the MCP client out of sensitive flows (SEP-1036)**

URL mode elicitation, from Model Context Protocol proposal SEP-1036 (created 2025-07-22, preserved as a historical record), sends users to an external URL instead of having the MCP client perform the sensitive interaction. The proposal gives two reasons. If the client obtained user tokens from a third-party authorization server, the MCP server would become a token passthrough server, which is explicitly forbidden. For payment flows, the client would need to perform PCI-compliant payment processing, which is not a desired requirement for MCP clients.